**How should knowledge base articles be laid out inside a Claude prompt?**

Wrap the whole set in a `<kb>` tag and give each article its own `<entry>` with three children: `<id>`, `<title>` and `<content>`. One entry from an IT support prompt looks like this:

```text
<kb>
  <entry>
    <id>2</id>
    <title>Connect to VPN</title>
    <content>1. Install GlobalProtect from software center
2. Open GlobalProtect, enter "vpn.ourcompany.com"
3. Use AD credentials to log in</content>
  </entry>
</kb>
```

Further articles go in as additional `<entry>` elements inside the same `<kb>`. This layout is a prompt pattern for retrieval grounding, which means basing Claude's answers on a fixed information set. The ID and title also give Claude something to cite if your response format asks which entry it used.